A geochemist doubts that an AI assistant belongs in his lab. He expects it to agree with whatever he says, to hide its working, and to stall on anything bigger than a laptop job.

Anthropic's page for the Claude Team plan for scientists makes claims on each point. It says Claude cites its sources, shows the math behind results, and pushes back when the evidence doesn't support a claim. On the work itself, it says Claude generates and tests hypotheses, writes code, and runs analyses on researchers' data. On scale, it says Claude moves compute from a laptop to hundreds of GPUs on demand. It also tells groups, "Your research data stays yours." These are Anthropic's own statements. As a principal investigator he can apply, and a verified group can start on free Standard seats, subject to limited availability.